**Troubleshooting context editing on the Claude API**

Context editing, set through the `context_management` parameter, clears old content from long conversations. It has two strategies: `clear_thinking_20251015` for extended thinking blocks and `clear_tool_uses_20250919` for tool results. The guidance below follows the Claude Cookbook memory tutorial for Claude Sonnet 4.6 (May 22, 2025), which described the feature as beta and required the `context-management-2025-06-27` flag.

**Thinking clearing is configured, but the request has no `thinking` parameter.** The `clear_thinking_20251015` strategy exists to remove thinking blocks that pile up and use tokens, and the tutorial states that it needs thinking enabled in the same call. Add `thinking={"type": "enabled", "budget_tokens": 1024}` or another budget.

**Both strategies are listed, with tool clearing at the top.** Reverse them. In a combined `edits` list, `clear_thinking_20251015` must precede `clear_tool_uses_20250919`.

**Tool results are being removed early in production.** Check whether the demo settings were copied:

```python
{
    "type": "clear_tool_uses_20250919",
    "trigger": {"type": "input_tokens", "value": 5000},
    "keep": {"type": "tool_uses", "value": 2},
    "clear_at_least": {"type": "input_tokens", "value": 2000},
}
```

Old tool results go once the `trigger`, an input-token threshold, is exceeded, and `keep` says how many recent tool uses survive. The 5,000-token value was deliberately low for demonstration. The tutorial recommends a trigger of 30-40k tokens in production.

**The `clear_at_least` value does not match the tools in use.** Size it to the results that the agent receives. Memory tool operations return roughly 50-150 tokens each. For large results, such as those from web search or code execution, the tutorial suggests higher values such as 3000-5000 tokens.